The link-review command in anthropics/claude-cookbooks (`.claude/commands/link-review.md`) lists four checks for Claude under the heading "Link Quality Checks." Broken Links means identifying links that might be broken or malformed. Outdated Links means looking for links to deprecated resources or old documentation. Security means ensuring that no link goes to a suspicious or potentially harmful site. Best Practices, the fourth check, covers conventions such as using HTTPS where possible. Claude applies the four checks to the changed files specified in the prompt.